**After `claude --bg`, how do I get back to the session, check on it, or kill it?**

Claude Code prints the session's short ID along with the commands for managing it. If you passed `--name`, the name follows the ID:

```text
backgrounded · 7c5dcf5d · flaky-test-fix
  claude agents             list sessions
  claude attach 7c5dcf5d    open in this terminal
  claude logs 7c5dcf5d      show recent output
  claude stop 7c5dcf5d      stop this session
```

Use `claude attach <id>` to open the session in your terminal, `claude logs <id>` to read recent output, and `claude stop <id>` to stop it. `claude agents` lists sessions in agent view, which is in research preview. When the service that hosts background sessions isn't already running, `Starting background service…` may print above this output.